**`temporality` to `Condition.clinicalStatus` in clinical-note-extract**

clinical-note-extract, a skill in Anthropic's anthropics/healthcare GitHub repository, assigns each finding a `temporality` value describing when the clinical note says it applies: current, historical or hypothetical. In the skill's optional FHIR export, two of these values set `Condition.clinicalStatus`, while `hypothetical` has no native field and is handled separately:

```
temporality: historical  →  inactive
temporality: current     →  active
```